A freelance journalist asks Claude about an interview she recorded on her Bota device and finds the remark she was looking for. Before quoting it, she wants to hear the person say it and read what came before and after.

With the Bota plugin from the Claude marketplace, results show up in Claude inside an interactive Bota card. Pressing Play on the card plays the exact moment that matched her question. For the surrounding exchange, she can open the full transcript, which shows speakers and timestamps. Tapping any line in that transcript starts playback from that line, so she can step back a few turns and listen to the question that prompted the remark.